# The `3-statement-model` Command in Claude for Financial Services

Claude for Financial Services is Anthropic's GitHub repository (`anthropics/financial-services`) of reference agents, skills and data connectors for investment banking, equity research, private equity and wealth management. Its vertical plugins bundle skills, slash commands and data connectors by financial-services vertical. One of them, the financial-analysis plugin, contains a short command file at `plugins/vertical-plugins/financial-analysis/commands/3-statement-model.md`. The whole file reads:

```markdown
---
description: Fill out a 3-statement financial model template
argument-hint: "[path to template file]"
---

Load the `3-statement-model` skill and populate a 3-statement financial model (Income Statement, Balance Sheet, Cash Flow Statement).

If a file path is provided, use it as the template. Otherwise ask the user for their model template.
```

The block between the dashed lines holds two fields. The `description` field gives the command's purpose, which is filling out a template. The `argument-hint` field shows what the command accepts as its argument: a path to a template file.

Below that block are the instructions addressed to Claude. The first sentence directs it to load the skill that shares the command's name, `3-statement-model`, and to populate the model. The parenthesis identifies the three statements in question: the Income Statement, the Balance Sheet and the Cash Flow Statement.

The remaining lines settle where the template comes from. A supplied file path is to be used as the template. When no path is supplied, Claude is instructed to ask the user for their model template.

The repository's README states that nothing in the repository constitutes investment, legal, tax or accounting advice, and that users are responsible for verifying outputs.